A dynamic workflow in Claude Code is a JavaScript script that orchestrates many subagents, and Claude can write one in two ways. The first is a request in the prompt, either in ordinary words or with the keyword `ultracode`. The second is `/effort ultracode`, after which Claude plans a workflow for every substantive task in the session. Existing workflow commands, such as the bundled `/deep-research` or a saved one, can simply be run. Dynamic workflows are available on all paid plans (on Pro, enable them in `/config`), with Anthropic API access, and on Amazon Bedrock, Google Cloud's Agent Platform, and Microsoft Foundry.